`3-statement-model` is a component of the Pitch Agent plugin on the Claude marketplace. According to the plugin's listing, it completes, populates and fills out 3-statement financial model templates. The three statements in such a template are the Income Statement, the Balance Sheet and the Cash Flow Statement. The listing says to use the component when someone asks to fill out model templates.